**Sending different kinds of requests in one batch**

A workload made of plain questions, image analysis, system-prompted requests and multi-turn conversations can travel in a single batch with the Message Batches API. All four types share one list in the Claude Cookbook's Python example, dated October 8, 2024. Each entry carries its own Messages parameters, and the whole list goes to the `requests` argument of `client.beta.messages.batches.create`, a method under `client.beta`. Here a single-turn question and a multi-turn conversation are submitted together.

```python
import anthropic

client = anthropic.Anthropic()
batch_requests = [
    {
        "custom_id": "simple-question",
        "params": {
            "model": "claude-sonnet-5-5",
            "max_tokens": 1024,
            "messages": [{"role": "user", "content": "What is quantum computing?"}],
        },
    },
    {
        "custom_id": "multi-turn",
        "params": {
            "model": "claude-sonnet-5-5",
            "max_tokens": 1024,
            "messages": [
                {"role": "user", "content": "What is DNA?"},
                {"role": "assistant", "content": "DNA is like a blueprint for living things..."},
                {"role": "user", "content": "How is DNA copied?"},
            ],
        },
    },
]
response = client.beta.messages.batches.create(requests=batch_requests)
```